**One extra line for hand-built Claude API requests in Ruby**

Some Ruby code assembles its own headers and sends requests to the Claude API with no Anthropic SDK involved. For the API's spans to link to that application's OpenTelemetry trace, the headers must carry the trace context of whichever span is active. A single line puts it there: pass the headers to `inject` on the `text_map_propagator` of `OpenTelemetry::Trace::Propagation::TraceContext`.

```ruby
# headers: the headers of the outgoing Claude API request
OpenTelemetry::Trace::Propagation::TraceContext.text_map_propagator.inject(headers)
```